Customers of a meal-plan service occasionally receive a plan that the agent was still fixing. The developer's code emails the plan as soon as the first check against the customer's goal finishes.

The code is reacting to `span.outcome_evaluation_end` in Claude Managed Agents (beta) without reading its result. An outcome is a goal defined for the agent to work toward, and this event marks the completion of one evaluation cycle. A `needs_revision` result means another cycle follows, so the code should keep waiting.

Four results are terminal: `satisfied`, `max_iterations_reached`, `failed` and `interrupted`. After any of them the service can stop waiting for further cycles. Terminal does not equal success, so a sensible design emails the plan on `satisfied` and sends the other three down a separate path, such as review by staff.